# Tutorial: modernizing a scheduling script, request first and prompt second

A Python script asks Claude to build shift schedules. Both its Claude API call and its prompt need attention.

## Part 1: the request

The old call uses extended thinking, where the developer picks a token budget:

```python
client.messages.create(
    model="claude-opus-4-6",
    max_tokens=16000,
    thinking={"type": "enabled", "budget_tokens": 10000},
    messages=[{"role": "user", "content": "..."}],
)
```

Swapping only the model name would fail, because Claude 4.7 and later models answer `budget_tokens` with a 400 error. The new call uses adaptive thinking, which leaves the amount of reasoning to Claude:

```python
client.messages.create(
    model="claude-opus-5-6",
    max_tokens=16000,
    thinking={"type": "adaptive"},
    output_config={"effort": "high"},
    messages=[{"role": "user", "content": "..."}],
)
```

This mirrors Anthropic's migration example. `claude-opus-5-6` is the latest Opus model, `max_tokens` is untouched, and `high` merely illustrates an effort level.

## Part 2: the prompt

The old prompt dictated an order of work: sort staff, fill weekends, fill nights, then balance hours. Revise it with three techniques.

1. **Generalize the instruction.** Keep the scheduling constraints, but replace the ordered plan with "think thoroughly." A hand-written plan often produces weaker reasoning than a general prompt, as Claude's reasoning frequently surpasses what a human would lay out.
2. **Add worked examples.** Include a few small rosters, each presented as a problem, the method to apply, and the expected answer. These multishot examples shape how Claude approaches similar cases in its thinking blocks.
3. **Request a self-check.** Ask Claude to verify the schedule against the constraints before it finishes. If the script is ever pointed at Claude Opus 5, remove this request, because that model verifies well without it.